So that cloud-hosted agents get better from one run to the next, Claude Managed Agents offers a process that runs on a schedule and looks back over earlier agent sessions. It brings patterns to the surface and curates memory, gathering recurring mistakes, shared workflows, and team preferences into a memory store that is more useful. Anthropic calls this feature dreaming.